"Without programmatic access" names the install path of Anthropic's MCP tunnel Helm chart (Claude Platform, research preview) that skips Workload Identity Federation. On this path the setup hook does not create a tunnel for you, so the work always begins with a tunnel made in the Claude Console. Record its ID (`tnl_...`), its tunnel token and its tunnel domain. In addition to `helm` and `kubectl`, the steps use `openssl`, version 1.1.1 or later.